The engineers at a logistics company keep saying that their AI coding tool changed how they work. A marketing coordinator down the hall wonders whether Anthropic has anything comparable for someone who doesn't write software.

Anthropic addresses this in its on-demand webinar "The Future of AI at Work: Introducing Cowork," which places Cowork third in an evolution it writes as Chat → Code → Cowork. In Anthropic's framing, Chat changed how people get answers. Claude Code then transformed how developers build software. Cowork, Anthropic says, "brings that same execution power to everyone." By that account, the coordinator is part of the audience for the third step, which extends beyond developers. The webinar uses this sequence to explain why Cowork exists and what problem it solves.